**Plan-validate-execute (Agent Skills pattern)**

Plan-validate-execute is a workflow pattern for Agent Skills, the packaged instructions and scripts that Claude uses for a task. Under this pattern, Claude first writes a plan in a structured format. A script then validates that plan, and only afterward is it executed. The complete sequence has five stages: analyze → create plan file → validate plan → execute → verify. Its purpose is to catch errors early, because Claude can make mistakes on complex, open-ended tasks.